Approval workflows and scheduled notifications in a Zoom Team Chat bot are both demonstrated by one official Zoom sample, which also suits developers working on enterprise integrations. When any of those three needs applies, the selection guide in the Zoom plugin for Claude points to zoom-erp-chatbot-sample, available at https://github.com/zoom/zoom-erp-chatbot-sample.